**In the Claude Python SDK, I called `runner.append_messages(message, tool_results)` with a refusal, and my function ran anyway. Is that a bug?**

That is how the Python tool runner (beta), the helper that executes your tools in an automatic loop, behaves. Taking over with `runner.append_messages(message, tool_results)`, where you supply the assistant message and results yourself, leaves the function running as usual. Put the approval check inside the tool function, and have it return a "user declined" result when approval is refused.

Exiting the loop with `break` does keep the function from running, but the call is left pending. Call `runner.close()` before you leave. For human-in-the-loop approval in general, a manual loop that you write yourself is the recommended design.